**Recovering a document that a Managed Agents agent wrote**

When an agent in the Claude Managed Agents beta saves its result to a file such as `/mnt/session/outputs/design.md`, the text is also available in the session's event log. An agent may write the same path more than once, so take the final match rather than the first. This Python SDK code collects every version for an existing `session`, using an `anthropic.Anthropic()` client:

```python
BETAS = ["managed-agents-2026-04-01"]
versions = [
    ev.input["content"]
    for ev in client.beta.sessions.events.list(session.id, limit=1000, betas=BETAS)
    if ev.type == "agent.tool_use"
    and ev.name == "write"
    and ev.input.get("file_path", "").endswith("design.md")
]
design = versions[-1] if versions else ""
```

The matching records are `agent.tool_use` events for the `write` tool.